Without Claude Code's organizational security default seated, a hook from a person's plugin is positioned above `privacy` by design, and it can see or answer an identity call that no organization's mod made. The data visible to it includes `accountId`, `accountCreatedAt` and, under a pin, the pinned `email` and the organization's fields. With the default seated, such a plugin is shut out of calling, seeing or answering the event: a `user`-tier caller gets `deny`, and all other callers bypass the user tier. The event is `session.identity`, and the plugin making the difference is sec-default.